**Q: When is a new runtime check allowed in the Anthropic SDK for Java?**

The REVIEW.md of anthropic-sdk-java flags as Important a new runtime check of an API response (including a model's tool input), or a new runtime type check of input the caller's types cover, where the code could go on without it. A clearer error for a value that would fail anyway, being more idiomatic, or being more robust doesn't justify one. Four cases are exempt: a null check on an optional value; a value that decides a security or permission question; a tool runner parsing a model's tool input into the tool's declared type; and reading into an error body that may not be an object, where that read would otherwise throw. In that last case, the fields it reads still pass through as-is.